Combining a system prompt stored in a file with extra text typed on the command line became possible in Claude Code 2.1.283, released September 25, 2026. The order is fixed: the text from the file is placed ahead of the inline text. The change covered two flags, `--system-prompt` and `--append-system-prompt`, each of which can be passed alongside its `-file` form.

```bash
claude --system-prompt-file base.txt --system-prompt "Focus on the tests."
```